A developer building a legal-intake chat for a small firm has one large application module that defines the assistant, configures its container and handles each visitor's conversation. She wants a principled line along which to split it. Claude Managed Agents recommends CLI for the control plane and SDK for the data plane. The control plane is agents (stored configurations of model, prompt and tools) and environments (templates for container provisioning). These are relatively static, so they are managed with the `ant` CLI as version-controlled files synced by `ant apply`. The data plane is sessions, the stateful interactions with an agent. Sessions are dynamic, so her application drives them through the SDK. After the split, the definitions leave the application code, and the chat handler calls `sessions.create()` with the stored agent ID whenever a visitor arrives.